During a code review, Kenji notices that a teammate's cleanup script for Claude Managed Agents logs which session was removed by reading `id` from the reply. The reply contains a second field that looks just like it, and the teammate asks whether the choice matters.

It does. The script calls the beta Delete Session endpoint of the Claude API, `DELETE /v1/sessions/{session_id}`, which answers with a `BetaManagedAgentsDeletedSession` object confirming the permanent deletion. In that object, `session_id` holds the ID of the deleted session, while `id` is deprecated, with `session_id` named as its replacement.

```json
{
  "id": "sesn_011CZkZAtmR3yMPDzynEDxu7",
  "session_id": "sesn_011CZkZAtmR3yMPDzynEDxu7",
  "type": "session_deleted"
}
```

Kenji asks for a one-line change so that the script reads `session_id` instead of `id`. In this example reply both fields carry the same value, so the logged text would be identical.